**`max_wait_seconds` compared with `timeout_seconds`**

`max_wait_seconds` is set on the wait tool's entry in `tools`, and `timeout_seconds` is an input that Claude may put on a `wait` call. For async tools on the Claude Messages API, the smaller of the two is the time limit for holding that call. If neither is set, no limit exists, so consider adding your own. The limit applies to one wait, and Claude can call `wait` again. To abandon a tool call that never finishes, end that call early.

```json
{ "type": "wait_20261101", "name": "wait", "max_wait_seconds": 600 }
```